**Design note: planning a long-output service around Resumable Messages**

*Context.* A report generator calls `claude-opus-5-5` through the Claude Messages API, and some outputs stop at `max_tokens`. The team is considering Resumable Messages, an opt-in beta (header `resumption-2026-10-08`) that supports this model and allows a paused turn to be resumed.

*Data model.* A turn and a request become separate records, because one turn can take several requests. For each response, the service keeps the complete blocks from `content` and the token from `stop_details.resumption` when its type is `available`. Items in `incomplete_content`, which show the unfinished block, are informational and are never sent back in `messages`.

*Cost tracking.* Spending is grouped by turn. The formula should come from the Resumable Messages pricing guidance, which sets out how a turn's requests are billed.

*Integration points.* Four neighboring areas have their own rules under Resumable Messages, and each one the service uses needs a review:

| Area | What to carry into the design |
| --- | --- |
| SDK | Streaming helpers move an incomplete block from `content` to `incomplete_content`. |
| Tools | A `tool_use` stop requires looking at earlier responses too, as they can have tool calls. |
| Message threads | Specific rules apply; review them before combining. |
| Message Batches API | Specific rules apply; review them before batching turns. |

*Open items.* Before the resume loop is built, three answers are needed from the feature's request rules and limits: the token's lifetime, which bears on how long a paused job can wait; the token's size, which bears on storage; and the set of fields that can change between requests. Those rules also cover stops with no token, which need a separate path.